**Five years: how long Anthropic keeps feedback and data allowed for improving Claude**

Five years is the retention period that Anthropic set for two kinds of data. One is data that a user chooses to let Anthropic use to improve Claude, and the other is feedback the user shares with Anthropic, such as a press of the thumbs up/down button. Anthropic's Privacy Policy introduced this as the Updated Data Retention Period, first dated September 28, 2025 and then made effective October 8, 2025.